The Anthropic account team is the place to ask before sending traffic through a new Claude Console workspace in two cases. One is an organization that doesn't have Legacy ZDR (zero data retention). The other is an organization that signed a separate ZDR addendum for its customers. Both cases concern platforms that are setting up separate workspaces to offer ZDR on Covered Models to their eligible customers, and in both the question comes before any requests go through the new workspace.